On the day her team's new Microsoft Sentinel workspace went live, Grace tried to load the past three months of Claude for Government admin events into it. The oldest record that came back was about a month old, and she suspected a mistake in her date format.

The cutoff is a limit of the Claude for Government Compliance API, the read-only endpoint that serves audit events such as sign-ins and role changes. It serves only the most recent 30 days of activity. A lower time bound earlier than that, such as a `since` value from three months back, is treated as 30 days ago, which matches what Grace saw.

She loads the 30 days that are available and then schedules a job that polls the endpoint and forwards each event to Microsoft Sentinel, so events reach her workspace while they are still inside that window.